**How do I tell who a row belongs to in the Anthropic Terraform provider's effective spend limits data, and why is the name sometimes blank?**

The `items.actor` attribute of `anthropic_beta_effective_spend_limits` has two nested attributes. One is `scoped_api_key_actor`, which holds `scoped_api_key_id`. The other is `user_actor`, which holds `deleted`, `email_address`, `name` and `user_id`, the user's tagged ID.

Both `email_address` and `name` are null when the account is unavailable or has been deleted. The `name` field, the user's current display name, is also null when no name is set. A null name therefore doesn't prove deletion. Check `deleted`, which is true only when the underlying account has been deleted.